**Checking a support bot without reading every reply**

Priya maintains a help bot for a bicycle retailer and checks its quality by skimming a few replies after each change. She wants a number that she can compare between versions.

The Claude Cookbook's Retrieval Augmented Generation (RAG) guide, published July 2, 2024, shows an end-to-end evaluation for this job. A judge model compares each Generated Answer (the system's reply) with a Correct Answer (the reference) and returns its reasoning followed by a true or false verdict:

```
<content>
<explanation>The Generated Answer is correct. ...</explanation>
<is_correct>true</is_correct>
</content>
```

Running accuracy is printed as questions are processed:

```
Processed 70/100 questions. Current Accuracy: 0.7571
```

The recorded run used Claude 3 Haiku for generation and Claude 3.5 Sonnet as judge, so current models will give different absolute values. A full run takes a while and may hit rate limits, depending on the usage tier.